A plugin version in the Claude Enterprise Plugins API has two parts that fall under a customer-managed encryption key, if the organization uses one. The first part is the version's files. The second is a group of five fields: `display_name`, `description`, `manifest_version`, `release_notes`, and `components`. While the key is unavailable, archive downloads of the files return `400`, and reads normally still succeed with those five fields set to `null`.